**Comparison: closing-checklist and dataroom-watcher in the Corporate Legal Plugin**

Building closing checklists is one of the jobs claimed by the Claude marketplace listing for Corporate Legal (claude.com/marketplace/plugins/corporate-legal). The same listing says that the plugin builds disclosure schedules, runs M&A diligence at scale with cited tabular review, drafts board consents and minutes in house format, and tracks entity compliance deadlines across jurisdictions. Two of its components involve the closing checklist, in different roles.

| | closing-checklist | dataroom-watcher |
|---|---|---|
| Main concern | What is blocking the deal's close | New document uploads to the virtual data room (VDR) |
| Relation to the checklist | Maintains it | Posts its status on a schedule |
| What it takes in | New items from diligence findings and schedule builds | Uploads to the VDR |
| What it shows | Status, critical path and days to close | Flags on new uploads matching high-priority categories |

The listing calls closing-checklist self-updating, since it ingests new items and tracks their status. For dataroom-watcher, the listing gives trigger phrases, including "VDR updates" and "what's new in the data room".

A question about what stands between a deal and its close therefore belongs to closing-checklist. A question about which documents have just been uploaded, and whether any fall into a high-priority category, belongs to dataroom-watcher.